Suppose several clusters run Claude Enterprise MCP tunnel deployments and you want all of them to rely on the same certificate authority (CA). That sharing isn't permitted with a setup token, the option where the deployed stack's setup component makes the CA. One common CA across clusters calls for a CA that you create, so the choice here is your own certificates.